Anthropic Sandbox Runtime (srt), a tool that enforces filesystem and network restrictions on processes at the OS level, filters network access by domain. Its proxy decides which domains a sandboxed process may connect to and does not otherwise inspect the traffic passing through. Responsibility for the policy sits with the user, who must make sure that only trusted domains are allowed. The domain lists go in the `network` block of `~/.srt-settings.json`:

```json
{
  "network": {
    "allowedDomains": [],
    "deniedDomains": []
  }
}
```